A freelance web developer, Marguerite, has two jobs today. The first is restructuring a client's checkout flow, where she wants to hear Claude's intentions before any file changes. The second is updating copyright text across a folder of templates, where approving each edit would be a chore.

The Claude Code VS Code extension has a permission mode for each job; the permission mode decides when Claude asks for approval. In **Plan** mode, Claude describes what it intends to do and waits for her approval before making changes, which fits the checkout work. In **Accept edits** mode, Claude edits most files in her workspace without asking, which fits the templates. That covers most files, not every file. She changes modes by clicking the current mode's name at the bottom of the prompt box and selecting the one she wants.